A course designer keeps his lesson videos on another website. He wants the matching Asana task to point to a video's web address, without uploading the video itself.

Asana's `POST /attachments` endpoint handles this case too. According to the asana-api skill's reference in Anthropic's claude-tag-plugins repository, an external link is attached in place of a file by sending four curl `--form-string` fields: `resource_subtype=external`, `parent`, `url` and `name`.

```bash
curl https://app.asana.com/api/1.0/attachments \
  -H "Authorization: Bearer ${ASANA_TOKEN}" \
  -H "Accept: application/json" \
  --form-string "resource_subtype=external" \
  --form-string "parent=TASK_GID" \
  --form-string "url=VIDEO_URL" \
  --form-string "name=Lesson 1 video"
```

The `parent` value is the task's gid, the string identifier that Asana uses for objects. This endpoint uses `multipart/form-data` and not JSON, so he calls `curl` directly. The skill's `asana` helper sets a JSON content type, which does not suit this request.